**API version `2026-10-21` rejects all three sampling fields**

API version `2026-10-21` of the Claude API accepts no value for `temperature`, `top_p` or `top_k`. The rule covers every Claude model, including Claude Opus 4.6 and Claude Haiku 4.5, which take these fields under version `2023-06-01`. A request that includes any one of them returns a 400 error, so the fields have to be left out.